**Self-hosted environments for Claude Code**

Self-hosted environments let an organization run Claude Code cloud sessions on its own infrastructure. They stand alongside Anthropic-hosted environments as a place for a cloud session to run. Every surface that starts a cloud session can route to one: the Desktop app, the Claude mobile app, the browser at claude.ai/code, the terminal with `claude --cloud`, cloud scheduled tasks, and Claude Tag.